**Describing a Claude plugin to every app**

To tell chat, Cowork, Claude Code, and Anthropic's directory what a Claude plugin is, an author supplies an identifier, a visible label, a version, a summary, who made it, and its license. Those map to the keys `name`, `displayName`, `version`, `description`, `author`, and `license`. The maker is written as a nested object rather than a string:

```json
"author": { "name": "Example Corp", "url": "https://example.com" }
```

Sample values for other keys include `"expense-reports"` for `name`, `"1.0.0"` for `version`, and `"MIT"` for `license`. The file holding them is the plugin manifest, `.claude-plugin/plugin.json`.